An outside accountant receives a month-end close packet from a florist client and needs to know how the transaction list behind it was produced. When the ledger is Xero, the month-end-prep skill in Anthropic's Small Business plugin tells Claude to state the scope in the packet itself. The "Reconciled" line reads:

"Xero (ledger: bills, invoices, and bank transactions for the month)."

The wording matters because Xero has no single monthly transaction-register read. The register was assembled from documents (bills and invoices) plus bank lines, pulled separately, and was not exported as one report. An accountant reading the packet needs that information, and the line gives it by naming the three parts that went into the register.